Dmitri, a freelance consultant, handles Bing ads for two clients. One sends him only report files, while the other is happy for him to work in the live account but dislikes surprise edits. He wants one tool for both clients.

Microsoft Ads Skills by PaidSync.ai, a plugin in the Claude marketplace, has two ways of working. It can use a person's Microsoft Advertising reports, which suits the first client. It can also work live through the PaidSync connector bundled with the plugin, which connects to mcp.paidsync.ai, and that suits the second. On the matter of surprise edits, the plugin's marketplace listing states that the skills ask for the user's approval before any change. By that account, Dmitri would be asked first whenever a skill wanted to alter something in the live account.